Someone removed a custom role or turned off a key version, and your Google Cloud Storage bucket for the Enterprise Frontier Safeguards (EFS) beta no longer works. Both cases are handled with `gcloud`. For the key version, check whether destruction is scheduled, use `restore` first if so, and then run `gcloud kms keys versions enable`. For the role, an apply doesn't help and you have 7 days to act, using `gcloud iam roles undelete`.